`anthropic-version` is a request header accepted by Delete External Key, the Claude API endpoint at `DELETE /v1/organizations/external_keys/{external_key_id}` that deletes an external key config. The header takes a string and is optional on this endpoint. Anthropic's curl examples for the endpoint include it with the value `2026-10-21`:

```bash
-H 'anthropic-version: 2026-10-21'
```